# A Pairing Session: Reviving an Old Files API Module

Priya and Tomás sat down to bring a dormant TypeScript module back into service. It used the Claude Files API, which stores uploads for use in Messages API requests.

**Tomás:** There's a constant here, `files-api-2025-04-14`. What is it?

**Priya:** That's the beta header the Files API took while it was in beta. The API is out of beta now, so the constant goes away. We call `client.files` on an ordinary `Anthropic` client and send no beta header.

**Tomás:** Does our installed SDK support that?

**Priya:** Only if `@anthropic-ai/sdk` is at 0.119.0 or later. Check the version first. After that, the setup is short:

```typescript
import Anthropic from "@anthropic-ai/sdk";

const client = new Anthropic();

for await (const f of client.files.list()) {
  console.log(`${f.id}: ${f.filename} (${f.size_bytes} bytes)`);
}
```

**Tomás:** The old module decides that a file is temporary when the `expires_at` key is present on it. Can that stay?

**Priya:** No. That test matched the header's behavior, because requests that send `files-api-2025-04-14` receive `expires_at` only when an expiry was set. Without the header, a file with no expiry comes back with `expires_at` equal to `null`. Compare the value instead:

```typescript
const isTemporary = uploaded.expires_at !== null;
```

Here `uploaded` is the object returned by `client.files.upload`.

**Tomás:** One more thing. Another team wants to reuse this module, and their traffic goes through Amazon Bedrock.

**Priya:** They can't use it there. The Files API is not available on Amazon Bedrock, and the same goes for Google Vertex AI.

They upgraded the SDK, removed the header constant and rewrote the expiry check.